`Skill(anthropic-skills:*)` and `Skill(claude-ai:*)` are allow rules whose reach Claude Code 2.1.282 narrowed. In that version they covered only skills synced from claude.ai, and did not extend to plugins or other skills that merely used one of those names. The next release, Claude Code 2.1.283, undid the change for the `claude-ai` name, so `Skill(claude-ai:*)` rules became ordinary prefix rules again.